By default, Claude Desktop on 3P asks for whichever OAuth scopes an MCP server advertises. An administrator can name the scopes instead, as one space-separated string in the server's `managedMcpServers` entry. Doing so stops being optional once the entry has a Tenant ID, turns on Auto-connect (sign-in without pressing Connect), or sends no OAuth `resource` parameter. In each of those setups the entry needs a value for `oauth.scope`.